**Seeing why requests were declined in traces**

Yuki traces her Ruby service with OpenTelemetry, the open standard in which each operation is recorded as a span. When Claude refuses a request, her own code copies the kind of refusal into the trace so she can chart it later.

The SDK client took over that job. Version 2.21.0 of the Anthropic Ruby SDK (2026-12-14) added the refusal category to the client's OpenTelemetry spans. After upgrading to 2.21.0 or later, Yuki finds the category on those spans and can drop her copying code.

Her colleague who writes administration scripts benefits from the same release. It added `allow_on_chats_and_sessions` to Project tag keys, and it began reporting automatic approvals of spend-limit increases, which his script that reviews those increases can now take into account.